**Is there a supported way to put our security vendor's scanner between a user's prompt and Claude, so the model never sees a rejected request?**

Yes, for Claude Enterprise organizations. The feature is called Inference hooks. You point Anthropic at an AI security server, which is an HTTPS service that your organization or your security vendor operates. When a user submits a governed prompt, Anthropic sends the conversation transcript to that server before inference runs and waits for a verdict of allow or deny. A request that receives a deny never reaches the model.

The work usually splits between two groups. Security and compliance teams use Inference hooks to enforce data policies inline, while developers build the AI security server that evaluates each request.